`/ship` in Claude Code can commit every uncommitted change, including new files, and push your unpushed commits. Prepare before typing it. In your shell, look at the state of the clone, then stash each file that shouldn't be in the pull request:

```
git status
git stash push -u -- <file>
```

Move commits that aren't ready to another branch. Once the watch, Claude's ongoing work on the pull request, has ended, `git stash pop` brings each stashed file back.